**Permission mode (Claude Code)**

A permission mode is the baseline approval behavior that applies to a Claude Code session. Six modes are available: `default`, `acceptEdits`, `plan`, `auto`, `dontAsk`, and `bypassPermissions`. The mode is the broad setting. Permission rules, which are settings entries that allow, ask about, or deny specific tool invocations, are finer controls that sit on top of it.